A project manager in a college IT office is drafting a schedule and wonders whether the second AI project will be as slow to prepare as the first, and whether colleagues who don't write software will touch a coding tool at all. Anthropic's case study on Syracuse University gives one data point for each question. Data preparation time for Syracuse's AI projects dropped from three months to six weeks between the first implementation and the second. On the second question, non-technical staff at Syracuse adopted Claude Code within one week of the pilot launch. One classroom development specialist with no Python experience used it to prototype control system software. Both numbers are results Anthropic reported for this one university, so the manager can cite them as Syracuse's experience.